**Retiring a slow tool without breaking the conversation**

A developer wants Claude to stop using a warehouse-query tool that was answered asynchronously earlier. Deleting its definition causes a 400 error, whether the call is still running or long finished, because every later request of the conversation needs it. A call that is still running also keeps its place in `messages`, together with all its results. The feature that the Claude API offers for taking such an async tool out of use is mid-conversation tool changes.